Eight tools appear on one brand-visibility listing in the Claude marketplace: `list_projects`, `list_brands`, `list_prompts`, `list_topics`, `list_tags`, `get_brand_report`, `get_domain_report` and `get_url_report`. All eight belong to Peec AI, the plugin that, by its listing's account, monitors and analyzes a brand's visibility across AI search engines. The set opens with `list_projects` and closes with `get_url_report`.